**Q: I'm estimating a bulk classification job on Claude Haiku 4.5. What's the per-token rate, and is there any way to pay less?**

Claude Haiku 4.5 costs $1 per million input tokens and $5 per million output tokens. Anthropic writes these rates as $1 / MTok and $5 / MTok, where MTok means a million tokens.

Sending the requests through the Batch API cuts both sides by 50%, which brings the rates to $0.50 per million input tokens and $2.50 per million output tokens.

As a worked example, take a job with 10 million input tokens and 2 million output tokens. At base prices it costs $10 plus $10, or $20. Through the Batch API, the same token counts cost $10.